The Messages API is the part of the Claude API meant for direct model interactions. Code sends messages to Claude for conversational interactions through `POST /v1/messages` at `https://api.anthropic.com`. The Messages API reference, found at `https://platform.claude.com/docs/en/api/messages/create`, gives the complete API specification for these interactions. Managed agent infrastructure is a separate subject, handled by the Claude Managed Agents endpoints.